**Q: I've always figured it's safest to list every contract we reviewed on the material contracts schedule. I assume Anthropic's corporate-legal plugin does that too?**

It doesn't. The `material-contract-schedule` skill in anthropics/claude-for-legal runs a cross-check before delivery that tests the schedule in both directions against the purchase agreement's Material Contract definition. That definition is made of prongs, meaning individual criteria such as a dollar-value threshold or an exclusivity provision.

For completeness, every contract that met a prong must be on the schedule. To avoid over-disclosure, no contract that fails to meet a prong may be on it. The skill's reason is that the schedule supports a rep, the representation in the purchase agreement that the schedule lists all Material Contracts: "it's a rep, not a data dump".